**How to become a tenant administrator in Claude for Government**

Someone who needs to work at the tenant level of Claude for Government, across all of the agency's organizations, gets there by request. The step is to contact a current tenant administrator and have that person add them. The addition is made on the Admins page, inside the tenant admin portal, where the list of tenant administrators is kept.